**Q: We switched `endUserAttribution` off in Claude Desktop on 3P, so our collector shouldn't see any user names now. Why do OS logins still show up?**

`endUserAttribution` controls whether the signed-in user's identity goes to your OpenTelemetry collector as `enduser.id`. The OS login name travels in a different attribute, `process.owner`, which is always sent. To replace it, set a static `process.owner` in `otlpResourceAttributes`.

Look at `otlpResourceAttributes` for `enduser.id` too. A static `enduser.id` there is sent even when `endUserAttribution` is off, and when the setting is on, the static value takes priority in telemetry over the identity that comes from the user's sign-in.